1Password for Claude is currently a beta. On the Claude side, it is offered on the paid plans (Pro, Max, Ultra, Team and Enterprise), works through Claude Desktop on macOS, and requires Claude in Chrome. On the 1Password side, customers with individual, family or business plans can use it. For Team and Enterprise organizations, the integration is turned off by default.